**Design note: a preflight token check for a Claude API service**

*Goal.* Before each message is created, the service calls the token counting endpoint (`client.messages.count_tokens` in the Python SDK) with the same inputs. The returned `input_tokens` value lets us keep prompts inside the model's context window and stay within our usage tier's rate limits.

*Cost and capacity.* Counting is free. It is capped in requests per minute (RPM) according to usage tier:

| Usage tier | Token counting RPM |
| --- | --- |
| Start | 5,000 |
| Build | 10,000 |
| Scale | 20,000 |

If the preflight volume outgrows our tier's figure, we can request higher limits.

*Isolation.* The counting limits and the message creation limits are independent of each other. A preflight call uses none of the message creation allowance, and creating a message uses none of the counting allowance.

*Caching.* Our requests carry `cache_control` blocks for prompt caching, which lowers cost and latency by caching prompt prefixes. Those blocks may stay in the counting request. We should not expect the preflight call to cache anything, however, because the estimate bypasses caching logic and caching takes place only in actual message creation.

*Request shapes.* PDF attachments are encoded with `base64.standard_b64encode(pdf_file.read()).decode("utf-8")` and sent in a user message next to a `text` block:

```python
{"type": "document", "source": {"type": "base64", "media_type": "application/pdf", "data": pdf_base64}}
```

Conversations with thinking on `claude-opus-5-6` pass `thinking={"type": "adaptive"}`, and an assistant turn's content can hold this block followed by a `text` block:

```python
{"type": "thinking", "thinking": "...", "signature": "..."}
```

Either shape returns its total as `input_tokens`, as in `{ "input_tokens": 88 }`.